A laundromat-chain support bot is being ported from `InvokeModel` to `Converse` on Claude on Amazon Bedrock (`bedrock-runtime`). Each request names the chain it serves, and Diego needs to know whether that field can stay where it is.

It has to move. The field is the user profile ID, which attributes a request to an end customer. On Amazon Bedrock it is generally a top-level `user_profile_id` field in the request body, and `InvokeModel` follows that rule. Showing only the relevant part of the body:

```json
{ "user_profile_id": "uprof_011CZkZCu8hGbp5mYRQgUmz9" }
```

`Converse` takes it inside the body's `additionalModelRequestFields` object:

```json
{
  "additionalModelRequestFields": {
    "user_profile_id": "uprof_011CZkZCu8hGbp5mYRQgUmz9"
  }
}
```

A header is no substitute for either form, because Bedrock doesn't read `anthropic-user-profile-id`. Diego also omits the ID from requests to Claude Opus 4.1, where including it can cause a `400`.